**Q: Some of our people have started using Claude Duet. We've already got inference hooks blocking prompts elsewhere in Claude Enterprise, so can I assume Duet is handled and move on?**

Inference hooks do run in Claude Duet, but don't skip verification. Test your policy in Claude Duet before you rely on it to block requests there.

Inference hooks, available on Enterprise plans, work by having Claude send each prompt to a server your organization hosts, which answers allow or deny according to your policy. While you're testing, look at the "Failure handling" setting too. By default, a request goes ahead without a check when your server can't be reached, returns an error, or doesn't answer in time.